"All Claude uploads are screened," reads a draft wiki entry at a drone mapping startup, where engineers work in Claude Code, analysts use Claude in Chrome, and sales staff use ordinary chats. The developer reviewing the draft needs to know whether the claim holds.

It doesn't. File checks, the beta feature for Claude Enterprise that sends upload details to an organization's AI security server, are built around chats and projects on claude.ai. These products and screens aren't checked, or aren't always checked:

- Claude Code
- Cowork
- cloud sessions, including a chat that continues as one
- the new version of projects
- the Files API
- Claude Tag
- Claude in Chrome

The entry should say that covered uploads in chats and projects are screened, list these products as outside reliable coverage, and warn sales staff that a chat continuing as a cloud session is among them.